**Q: I'm new to this and would like to see what comes out before I set anything up. Does the claude-code-monitoring-guide repo show an example of a finished report?**

It does. Look for the file `sample-report-output.md` in the anthropics/claude-code-monitoring-guide repository on GitHub. It contains a sample report generated by the Claude Code ROI report generation prompt, and `report-generation-prompt.md` links to it under the heading Sample Output. That prompt has Claude combine a team's sprint velocity from Linear, read through the Linear MCP integration, with Claude Code metrics supplied as JSON, and then write a productivity report.